**`Server` in the MCP Kotlin SDK**

`Server` is the Model Context Protocol (MCP) Kotlin SDK class that creates a server instance. It takes an `Implementation`, holding the name and version, and `ServerOptions`, holding the capabilities. The weather tutorial builds a server that offers tools, which are functions an LLM can call with user approval:

```kotlin
val server = Server(
    Implementation(
        name = "weather",
        version = "1.0.0",
    ),
    ServerOptions(
        capabilities = ServerCapabilities(tools = ServerCapabilities.Tools(listChanged = true)),
    ),
)
```

Tools are registered on the server right after this step, before the transport is created.